A catering marketplace's engineer granted herself one permission, the one for connecting a bucket, and now wonders what else she needs to test, view, rename and remove that connection for the menu-suggestion service.

On Claude Platform on AWS, storage for Enterprise Frontier Safeguards (EFS, in beta) has a separate IAM action for each task on a storage destination. A custom policy must allow these `aws-external-anthropic` actions on `Resource: "*"`:

| Task | Action |
| --- | --- |
| Connect a destination | `RegisterAccountExternalStorage` |
| Run **Test setup** | `ActivateAccountExternalStorage` |
| View a destination | `GetAccountExternalStorage` |
| List destinations | `ListAccountExternalStorages` |
| Change the display name | `UpdateAccountExternalStorage` |
| Delete a destination | `DeregisterAccountExternalStorage` |

The second row matters early, because workspaces can use the bucket once **Test setup** passes. Deleting a destination doesn't delete the S3 bucket. The `AnthropicFullAccess` policy already includes permission to set up storage.